Token counting on Claude Platform is eligible for zero data retention, abbreviated ZDR. The eligibility has a condition: restrictions apply to Covered Models. Token counting is the stable feature, reached on the Claude API through the `messages/count_tokens` method, that reports the number of input tokens in a message before that message is sent to Claude.